**When stderr output never reaches the MCP client**

Host applications capture stderr automatically for local stdio servers, but that behavior does not extend to every Model Context Protocol (MCP) transport. If a server's logs have to be collected through OpenTelemetry or a server-side aggregation setup of the developer's own, and its requests and SSE streams are examined with curl or the browser DevTools Network panel, the situation described is that of Streamable HTTP. On that transport the client does not capture the server's stderr.